**`runId` in TestDino's manual-run tools**

`runId` is the parameter that identifies a manual execution run in TestDino's manual-run tools. According to the `testdino-manual-runs` skill in the TestDino plugin, it accepts two kinds of value: an internal ID, or a counter-style ID like `RUN-12`. A counter-style ID is the short prefix-and-number form, and it is the one that appears in the skill's sample requests, including this one:

```text
show all test cases in run RUN-12
```